Fallback credit, the Messages API beta that makes retrying a refused request on another model cheaper, accepts four different beta headers on the Claude API, Claude Platform on AWS, Claude Models on Google Cloud (Anthropic managed) and Microsoft Foundry. They are `fallback-credit-2026-07-01`, `server-side-fallback-2026-07-01`, `fallback-credit-2026-06-01` and `server-side-fallback-2026-06-01`. The headers are alternatives, so any one of the four meets the requirement on these platforms.